**Q: Thawing and dilution steps: where do they go in the NIH-FDA clinical trial protocol template?**

Section 6.2.4, "Preparation," is the place, with an alternative. The template says to include thawing, diluting, mixing and reconstitution/preparation instructions there, as appropriate, or within a manual of procedures (MOP) or standard operating procedure (SOP). Section 6.2.4 describes how the study intervention and the control product are prepared, including any preparation required of study staff, study participants or both. In a device trial, it should carry any relevant assembly or use instructions. Anthropic includes the template as an asset of the clinical-trial-protocol skill in its anthropics/healthcare GitHub repository.